Reviewing a change set for a music-lesson booking assistant, a developer counts seven new IAM roles and worries about one thing in particular: could any of them overwrite the replies her team writes to review cases?

No role in the Enterprise Frontier Safeguards (EFS) Amazon S3 stack on Claude Platform can write, change or delete the customer's responses. Anthropic's roles can read them.

All seven roles are created in every stack, used or not, so that a later choice about what to keep in the bucket needs no stack update. For the same reason, the policies hold statements that Anthropic did not use when the template was written:

- `ListUnfinishedMultipartUploads`
- `ReadInventoryManifests`
- `ListInventoryReports`
- `ReadBucketTags`
- `ReadIntelligentTieringConfiguration`
- `DescribeBucketKey`

She should leave them in place. The file from the Claude Console is deployed as it is, and roles and their policies are not edited afterwards.